Code that already calls `client.messages.create(...)` or `client.beta.sessions.*` on the standard `Anthropic()` client keeps that calling style when the Anthropic-operated API is reached through a Google Cloud project. What differs is how the client is constructed, and availability has to be checked feature by feature. In Python, the beta client for this platform, Claude Models on Google Cloud (Anthropic managed), is `AnthropicGoogleCloud`:

```python
client = AnthropicGoogleCloud()  # in place of Anthropic()
```